**Skill text size limits under skill scanning in Claude Desktop on 3P**

Skill scanning's size limits decide how much text a skill can hold while scanning is on in Claude Desktop on third-party (3P). If the model list has a model that allows larger skills (Claude Opus 5.6, Opus 5.5, Sonnet 5.6 or Sonnet 5.5; only the 5.5 models before 19.56994.0) under a recognized ID, the app doesn't save a skill with more than 1 MB of text. With any other model list, it refuses a text file over 100 KB or more than 400 KB of text. Before Claude Desktop 18.35363.0, the 100 KB and 400 KB limits apply to every model list.